**List Service Account Workspace Members and archived workspaces**

List Service Account Workspace Members, the Claude API endpoint at `GET /v1/organizations/workspaces/{workspace_id}/service_accounts`, returns a 400 status when `workspace_id` refers to an archived workspace. Memberships of an archived workspace can still be audited through a different route, which starts from the service account instead of the workspace:

```
GET /service_accounts/{id}/workspaces
```